**New to this. When my agent runs a shell command on self-hosted Claude Managed Agents in Kubernetes, where does it actually execute? Do all sessions share a container?**

Sessions don't share one. Each session gets its own sandbox pod, and a worker inside that pod runs the agent's shell and file tools.

Those pods come from the `cma-sandboxes` Helm chart, one of two charts in the release archive for self-hosted Claude Managed Agents (you request access through your Anthropic account team). It runs the sandbox pods and a component called the dispatcher in the namespace `cma`. The dispatcher polls the server for work and hands each session a sandbox pod. The servers it polls are installed by the separate `cma-server` chart, in the namespace `cma-server`.